**Q: My code is fully synchronous, so the raw-response changes in `anthropic` 1.x only hit async users, right?**

Only the `await` part is limited to async. On the `anthropic` Python SDK 1.x, every result of `.with_raw_response`, sync or async, changes in the same way: `.text` becomes the method `.text()`, and `.content` becomes `.read()`. Type annotations naming `LegacyAPIResponse` must be replaced as well.

Async callers have an extra step, since `parse()`, `json()`, `text()` and `read()` all need `await`. With `raw` standing for a raw response:

```python
# 0.x
body = raw.text
data = raw.content

# 1.x, sync
body = raw.text()
data = raw.read()

# 1.x, async
body = await raw.text()
data = await raw.read()
parsed = await raw.parse()
```

Running `pyright` or `mypy` with 1.x installed flags nearly all missed call sites.